**Q: I thought the Marketing plugin for Claude Cowork only wrote posts and emails. Does it do anything for planning a launch?**

It does more than drafting. The Marketing plugin includes a skill called `/campaign-plan`, which generates a full campaign brief. The brief covers objectives, audience, messaging, channel strategy, a content calendar, and success metrics.

Writing individual pieces is the job of a different skill in the same plugin, `/draft-content`, and a third, `/brand-review`, checks content against your voice, style guide, and messaging pillars. Describe the task in Claude Cowork and the relevant skill runs. If your admin manages plugins, the Marketing plugin may not be available to you yet.